**Q: How can I tell whether a full-repo Claude Security scan really accounted for every directory?**

Check `coverage.completenessCheckOutcome`, which the report's Coverage section relays. On a whole-repository scan, the workflow of the Claude Security plugin for Claude Code requires the inventory to account for every top-level directory as either scanned or explicitly skipped. The field takes four values:

- `"checked"`: the whole tree is accounted for.
- `"partial"`: some top-level directories were neither scanned nor skipped. `coverage.unaccountedTopLevelDirs` names them, and the report lists every one.
- `"not-checkable"`: completeness could not be checked, and the report must say so plainly.
- `"not-applicable"`: the run was a diff, commit or scoped scan, or a low-effort run with no inventory.

The plugin's report spec notes that with `"partial"`, a "no findings" result would otherwise overstate coverage.